New to VS Code, a research assistant named Omar has two small frustrations with Claude. He can't find an action when he doesn't know its keys, and one shortcut he did memorize fails him while his cursor is in a code file.

Most commands of the Claude Code VS Code extension can be run by name. Omar opens the Command Palette with `Cmd+Shift+P` on Mac or `Ctrl+Shift+P` on Windows and Linux, then types "Claude Code". A few commands are missing from the palette; `claude-vscode.toggleDictation`, which starts or stops voice dictation, is one.

His second problem is about focus. Some shortcuts require Claude to be focused. For those, he runs the **Focus Input** command from the editor, which moves focus to the prompt box, and then presses the shortcut.